**Can a streamed call still give me `message.content` to iterate?**

*Experienced with `create()` in the Anthropic Python SDK. I'm asking `claude-opus-5-6` for a very long report, and I want no event handlers.*

Yes. Open the stream, call `stream.get_final_message()`, and treat the result as an ordinary `Message`. The SDK requires streaming for large `max_tokens` values to avoid HTTP timeouts, and this helper gathers the events for you.

```python
client = anthropic.Anthropic()

with client.messages.stream(
    max_tokens=128000,
    messages=[{"role": "user", "content": "Write a detailed analysis..."}],
    model="claude-opus-5-6",
) as stream:
    message = stream.get_final_message()

for block in message.content:
    if block.type == "text":
        print(block.text)
```

The final loop checks `block.type == "text"` so that `block.text` is printed only for text blocks.